One part of a prompt may deserve an hour in the cache while a later part needs only the default 5 minutes. A single Claude API request can give each part its own lifetime, as long as the block marked `"ttl": "1h"` sits earlier in the prompt than every 5-minute `cache_control` block. Placing a 5-minute entry ahead of a 1-hour entry breaks this requirement, which is the ordering rule for mixing TTLs in prompt caching.